Omar builds internal dashboards and works with Claude Code in the auto permission mode, with Bash sandboxing on so that Claude's shell commands reach only certain hosts (websites or servers). A command that pulls sample data from a statistics server is refused. He has already put the server in the `sandbox.network.allowedDomains` list, so he asks Claude why the sandbox network proxy turned it away. The proxy's reason reads:

```
not in this command's allowed_domains
```

This message refers to `allowed_domains`, a parameter on the individual command, and the host was missing from it. In the auto permission mode, the fix is to ask Claude to rerun the command with the host in the command's `allowed_domains` parameter. Omar names the statistics server in his request and asks for the rerun.